**Building a progress spinner for advisor calls in Claude Managed Agents. Can I hide it when the thread goes idle?**

Only if the spinner tracks the thread and not the advice. In Managed Agents (beta), the platform spawns a thread named `anthropic.advisor` for every consultation with the advisor model, and that thread terminates itself afterward. The typical sequence is:

1. `session.thread_created`
2. `session.thread_status_running`
3. `agent.thread_message_received` (the advice)
4. `session.thread_status_idle` (`stop_reason: end_turn`)
5. `session.thread_status_terminated`

Event 3 isn't guaranteed to come before events 4 and 5, so an idle or terminated thread doesn't show that delivery happened. Mark the advice as received when `agent.thread_message_received` arrives. A consultation that fails or is interrupted can end without advice, so allow for that case.